A language school's developer, Hana, is wiring a lesson planner to a Model Context Protocol (MCP) server. The server has a quiz prompt with blanks for a topic and a number of questions. Her form produces the number 10, and she is about to send it as a bare JSON number.

The value has to go as text. In MCP specification version 2026-07-28, a client gets a prompt with the `prompts/get` method, and the optional `arguments` field of its parameters holds the arguments used for templating the prompt. That field is typed `{ [key: string]: string }`, so every value is a string, including counts. With her made-up argument names, this part of `params` reads:

```json
"arguments": {
  "topic": "past tense verbs",
  "questions": "10"
}
```

Hana converts the form's number to `"10"` before sending. A request with nothing to fill in can omit `arguments` entirely.